Say a developer uses a personal key scoped to the organization, holds the `developer` role, and tries to delete a webhook endpoint. Deleting needs the `admin` role, so the reply is a `403` that names the missing permission. Had the same developer sent a kind of credential that these requests don't accept, the reply would have been a `404` instead. This is how Claude API organization webhooks (beta), managed through the Admin API, report role problems and credential-type problems.